**Briefing: the You.com Agent Skills plugin**

You.com Agent Skills is a plugin in the Claude plugin marketplace on claude.com. It packages agent skills from You.com, and its marketplace listing names three jobs for them: searching the web, carrying out research that comes with citations, and extracting content.

The listing's summary line breaks the same plugin down into five skill areas. These are search, contents, research, finance, and integration discovery. Search, contents and research correspond to the three jobs above, while finance and integration discovery extend the plugin beyond them.

Guidance accompanies the skills on five topics, which the listing gives as MCP, ARD, API-key, OAuth, and MPP/x402 payments. MCP, ARD and MPP appear there only as abbreviations.

The plugin also supplies guided integrations, and the listing names eight targets for them:

- Vercel AI SDK
- Claude Agent SDK
- OpenAI Agents SDK
- crewAI
- LangChain
- Microsoft Teams.ai
- direct REST API
- bash CLI

Although You.com Agent Skills is listed in a Claude marketplace, the Claude Agent SDK is only one of those eight targets. Six of the entries are named SDKs or frameworks. The last two, the direct REST API and the bash CLI, are interfaces rather than named frameworks.